**Multi-region and regional endpoints: cost and traffic types**

Multi-region and regional endpoints on Claude Models on Google Cloud (Google managed) cost 10 percent more than the global endpoint for Claude 4.5 and later models. In the regional case, the premium reflects infrastructure costs for dedicated regional capacity. Pay-as-you-go traffic is accepted by these two types and by the global endpoint alike. Provisioned throughput is different: which endpoint types offer it for a given model is shown on that model's page, opened from Google Cloud's "Anthropic's Claude on Google Cloud models" page.